**I'm wiring up project deletion with Anthropic's Compliance API. Which request headers does that endpoint define, and is `x-api-key` mandatory?**

Two headers are defined for `DELETE /v1/compliance/apps/projects/{project_id}`, the Delete project endpoint:

- `anthropic-version`, a string. It isn't marked optional, so include it.
- `x-api-key`, also a string, but optional.

So `x-api-key` is not mandatory here. The curl example for this endpoint leaves it out, sends `anthropic-version: 2026-10-21`, and supplies the compliance API key as a Bearer token in the `Authorization` header instead:

```bash
curl https://api.anthropic.com/v1/compliance/apps/projects/$PROJECT_ID \
    -X DELETE \
    -H 'anthropic-version: 2026-10-21' \
    -H "Authorization: Bearer $ANTHROPIC_COMPLIANCE_API_KEY"
```